`.agent(agent.id())` is the ID form for naming an agent on the session builder in the Anthropic Java SDK's Claude Managed Agents (beta) bindings. Here `agent` is the object returned earlier by `client.beta().agents().create()`, and `id()` gives its identifier. The builder also takes a typed object in place of the plain ID:

```java
// ID form
.agent(agent.id())

// Typed form (builder calls go where the dots are)
BetaManagedAgentsAgentParams.builder()...build()
```

Both forms refer to an agent that has already been created.